**How do I tell whether a Claude API response wants a tool?**

*Do I have to scan Claude's text for phrases like "let me check that"?*

No text parsing is needed. Every Claude API response message has a `stop_reason` field, and when Claude decides to call a tool, that field is set to `"tool_use"`. Any other value means Claude is not asking for a tool on this turn. In Python, inside the loop that repeatedly calls Claude, the exit check is two lines:

```python
if response.stop_reason != "tool_use":
    break  # Claude is done, no more tools needed
```

While the value is `"tool_use"`, execution continues past this check, so your code runs the requested tools and calls Claude again.